The oldest machine at a farm equipment dealer is failing. It was the first one set up to let Claude check parts inventory, and a newer machine has been living on copies of its certificate.

In a Claude Enterprise MCP tunnel on Docker Compose, an added host uses the first host's server certificate and certificate authority (CA). Removing a first host while keeping added hosts that use its certificate is the only case that calls for moving the CA. Promote an added host:

1. Copy everything in `data/` except `connect-token` from the first host to it, with the same owner and mode.
2. Delete any transfer copy, but keep your backup of `data/`.
3. Move the daily renewal to that host.
4. Create both containers again there.

In any other single-install removal, skip this step.